Priya moved to a new employer and noticed two differences. At her old job, Claude offered a protected box for entering passwords while browsing, and it could pull a login code out of her email for her to approve. At the new company, neither happens, and she has asked the help desk whether her install is broken.

The cause may be the organization's configuration rather than a fault. The two features are the secure sign-in form, used in Claude Desktop's built-in browser and in Claude in Chrome, and the finding of one-time sign-in codes in connected apps. Some organizations don't get either one, including those that have enabled HIPAA, zero data retention, or customer-managed encryption keys. The help desk can check whether any of those three is enabled; other organizations may also lack the features, since that list isn't exhaustive.